A developer who runs Claude Managed Agents tools in their own container does not have to keep a worker polling around the clock. Self-hosted sandboxes get their work from a queue on Anthropic's side, and processing of that queue can be triggered by an event: the `session.status_run_started` webhook, which signals the start of a session run. When the delivery arrives, your code empties the queue and then stops polling. This alternative to the always-on `EnvironmentWorker.run()` loop is called webhook-driven wake.